YUV420 (I420) for video and PCM for audio are the two formats in which a Windows application receives raw meeting data from the Zoom Meeting SDK. A developer who wants to pull this raw data out of a Zoom meeting can follow the raw video capture example that ships with the partner-built Zoom plugin for Claude, published in Anthropic's knowledge-work-plugins repository on GitHub.